Before the Claude Messages API can supply earlier turns from its own storage, it has to receive them once in full. A support bot that manages message threads (beta) without the SDK helper therefore opens with its system prompt and every message it has so far, and asks the API to store them. The value that makes this request in the Python SDK is `thread={"type": "create"}`.

```python
SYSTEM = "You are a support agent for Acme. Keep replies short."
history = []
new_messages = [{"role": "user", "content": "Hi! I have a question about an order."}]

reply = client.beta.messages.create(
    model="claude-opus-5-6", max_tokens=16000, cache_control={"type": "ephemeral"},
    system=SYSTEM,
    messages=history + new_messages,
    thread={"type": "create"},
    betas=["message-threads-2026-08-12"],
)
```